# Code review: a body for `POST /v1/messages/batches`

A teammate submitted this body for the Message Batches API, which processes many Messages API requests together. `MODEL_ID` stands in for the chosen model.

```json
{
  "requests": [
    {
      "custom_id": "order #1",
      "params": {
        "model": "MODEL_ID",
        "max_tokens": 300,
        "stop_sequences": "END",
        "messages": [{"role": "user", "content": [{"type": "text", "text": "Hello, Claude"}]}]
      }
    },
    {
      "custom_id": "order #1",
      "params": {
        "model": "MODEL_ID",
        "max_tokens": 300,
        "messages": [{"role": "user", "content": "Hello, Claude"}]
      }
    }
  ]
}
```

**Must fix: the IDs.** The value `order #1` contains a space and a `#`, and neither fits the pattern `^[a-zA-Z0-9_-]{1,64}$`. A `custom_id` may use letters, digits, underscores and hyphens, with a length from 1 to 64 characters. The value is also repeated, although each request in a batch needs a unique one. Use `order-1` and `order-2`. Results may arrive in a different order from the requests, and these IDs are how the two get matched.

**Must fix: the type of `stop_sequences`.** The parameter is an array of strings, so write `["END"]`. The code that reads results should handle both outcomes. When the model hits a custom sequence, `stop_reason` is `"stop_sequence"` and the `stop_sequence` field contains the string that matched. When the model finishes its turn naturally, `stop_reason` is `"end_turn"`.

**No change needed: the two `content` styles.** The first request uses an array of typed content blocks and the second uses a plain string. Both are valid, and here they are equivalent, because a string is shorthand for an array with one block of type `"text"`. Choosing one style would only improve consistency.